# Troubleshooting: `no matches for kind "SandboxTemplate"` on GKE

**Applies to:** Claude Managed Agents self-hosted sandboxes on GKE, installed with the Helm chart `cma-sandboxes`.

**Symptom.** `helm upgrade` stops with `no matches for kind "SandboxTemplate"`, and `kubectl api-versions | grep agents.x-k8s.io` prints `v1beta1` alone.

**Cause.** GKE 1.37.2-gke.1325000 removes the `v1alpha1` Agent Sandbox API, and the cluster lost that version before the release was moved to `v1beta1`.

**Before the fix.** Proceed only once `kubectl api-versions` has stopped printing `v1alpha1`. Take `gke.sandboxAPIVersion` out of the settings file, and leave every other `egress` and `gke` setting as the release has it, because the reinstall removes no policy that different settings would drop. No session gets or resumes a sandbox until the commands finish.

**Fix.** These commands replace the normal migration step of deleting the warm pool and running `helm upgrade`:

```sh
kubectl -n cma delete sandboxtemplate,sandboxwarmpool cma-sandbox --ignore-not-found
kubectl -n cma delete secret -l owner=helm,name=cma
helm install cma oci://us-docker.pkg.dev/anthropic-public-registry/sandboxes/charts/cma-sandboxes --version <newer version> --namespace cma -f cma-values.yaml --wait
kubectl -n cma rollout restart deployment cma-dispatcher
```

They delete the two objects Helm cannot update, plus Helm's history of the release, and then install over what remains. Sandboxes, volumes and network policies are untouched.

**Afterwards.** Point the objects that existing sandboxes own at the new API version:

```sh
for object in $(kubectl -n cma get pvc,secrets,pods,services -o jsonpath='{range .items[?(@.metadata.ownerReferences[0].apiVersion=="agents.x-k8s.io/v1alpha1")]}{.kind}/{.metadata.name} {end}'); do
  kubectl -n cma patch "$object" --type=json -p '[{"op":"replace","path":"/metadata/ownerReferences/0/apiVersion","value":"agents.x-k8s.io/v1beta1"}]'
done
```

Any volume whose sandbox was deleted before this patch stays until you delete it. Compare `kubectl -n cma get pvc` with `kubectl -n cma get sandboxes` to find such volumes.